# Growing the circle of Claude Code users

A Claude Code champion is an engineer who uses Claude Code well, shares what they learn in the open, and makes it easy for teammates to follow. Anthropic's Claude Code champion kit describes three behaviors for the role, and the third, growing the circle, concerns what happens once the champion steps back. Building a program or owning a rollout is not the aim. The champion sets up a few lightweight habits so that adoption keeps moving without anyone actively driving it. The test of success is that people other than the champion are answering questions in the team channel.

The first habit is a shared place to talk. That can be a new `#claude-code` channel or a recurring thread in a channel the team already has. The champion pins the Claude Code Quickstart link and one strong example, then answers questions publicly so that everyone watching gains from each reply. Setup takes about five minutes, and the effort is ambient afterward.

A second habit is a show-and-tell thread, started every Friday with the question "What did Claude help you with this week?" It calls for no preparation, slides or meeting, because screenshots and short descriptions are enough. The cost is roughly two minutes a week.

Newcomers get a more personal offer: one fifteen-minute pairing session on a first task. A single successful result on a person's own code persuades better than any presentation.

Succession completes the set. The colleague who brings the champion the most questions is usually ready to take on the role. The champion forwards the kit to that person, and the two split responsibility for the channel, which takes negligible effort.